**We already built our own retrieval logic for picking tools. Does on-demand tool loading with Claude force us onto Anthropic's search?**

It doesn't. The built-in tool search tool is a server-side tool, meaning the Claude API runs the search over your catalog for you, using either the regex variant (`tool_search_tool_regex_20251119`) or the BM25 variant (`tool_search_tool_bm25_20251119`). Developers can also implement a custom client-side tool search, in which the searching is done by their own code. That gives you two routes. You can add one of the built-in variants to `tools` and let the API handle lookups on Claude 4.5 and later models, or you can base a client-side implementation on the retrieval logic you already have.